A trademark attorney for a cosmetics startup has found a competitor whose name sounds somewhat like her client's. It is a close call, and she worries that a drafting assistant will quietly treat it as settled.

The `/ip-legal:cease-desist` skill, in the ip-legal plugin of Anthropic's claude-for-legal repository, instructs against that. It follows `## Decision posture on subjective legal calls` in the practice profile, the configuration written by the plugin's cold-start interview. The rule covers uncertainty about five things: whether there is infringement, whether a mark is confusingly similar, whether a work is substantially similar, whether a claim is colorable, and whether sending is safe. In those cases the skill tells Claude: "do not silently decide it's fine." Claude is instead to flag the question for attorney review, surface the factors cutting both ways, and note the uncertainty. The skill's reason is that sending on an assumption is a one-way door.